**Skip all approvals (Claude Cowork)**

**Skip all approvals**, shown as **Skip** on the picker, is the Claude Cowork approval mode in which Claude never pauses, even for unsafe actions. It also applies to connectors: a connector tool whose permission is set to **Needs approval** runs without asking you. Selecting this mode can put your data at risk. On Team and Enterprise plans, members see it only after an admin allows it.